**Q: Just checking: for the Zoom Docs MCP tools in the Claude Zoom plugin, it's only two scopes, one for writing and one for reading?**

Yes. The `zoom-mcp` skill in the partner-built Zoom plugin (anthropics/knowledge-work-plugins) reports that the official docs page shows two granular scopes for the documented Zoom Docs MCP tools:

- `docs:write:import` creates a new file by import.
- `docs:read:export` reads file content in Markdown format.

These apply to Docs work, which the plugin sends to the dedicated `zoom-docs-mcp` server at `mcp.zoom.us`. The same two scopes also appear in the skill's list of key scopes for the main Zoom MCP server, alongside the search, meeting and cloud recording scopes.